**Where the string `"code_execution_20260120"` goes in a Go request**

Programmatic tool calling on the Claude API ties a custom tool to code execution in two places, and both carry the same 20260120 version. One is a string placed on the custom tool; the other is a separate entry in `Tools` for the code execution tool, whose Go type is `anthropic.CodeExecutionTool20260120Param`. The string sits inside a slice of strings, the `AllowedCallers` field of `anthropic.ToolParam`:

```go
AllowedCallers: []string{"code_execution_20260120"},
```

The matching entry, which has to be declared beside that tool, looks like this:

```go
{OfCodeExecutionTool20260120: &anthropic.CodeExecutionTool20260120Param{}},
```